**Design note: what the workspace allowlist confines in Claude Desktop on 3P**

`allowedWorkspaceFolders` in the managed configuration of Claude Desktop on third-party (3P) names root folders and governs what users can attach to a session. Its reach depends on which component touches the file.

*Tasks in the Claude tab.* Folders outside the roots can't be attached. Listed folders, however, are readable by Claude without being attached, and in Auto mode Claude can also change their files unless the entry has `mode` set to `ro`.

*An attached read/write folder.* The agent's access matches that of the user's OS account. Claude Desktop blocks certain protected locations in the Claude tab, `~/.ssh` for one, though the blocked set misses some files that hold credentials.

*Claude's file tools in Code sessions.* These can't open files beyond the roots. The exceptions are plugin files and, in a local session, Claude Code's own plan files.

*Shell commands in Code sessions.* The Code sandbox is their only confinement.

| | Sandbox applies | Sandbox doesn't apply |
|-|-|-|
| Changing files outside the roots | Blocked for most files | Not confined by the allowlist |
| Reading files outside the roots | Allowed, except locations hidden by `blockReadsOutsideWorkingDirectories` if set | Not confined by the allowlist, and that setting hides nothing |

The sandbox doesn't apply on Windows devices or on hosts that lack the sandbox dependencies. On those machines, only some commands need approval.

*Local MCP servers.* They run as the user, and the allowlist places no limit on them.